A nightly alert at a podcast hosting company fires for every Claude security item that is not marked as passing, and many alerts have nothing to fix. The developer wants to know which leftovers call for a person.

Two Security posture results, read through the Compliance API, sit outside pass and fail. `not_attested` marks a manual control, one decided by a person, with no attestation in effect. An attestation is a person's recorded statement about the control, made on the Security posture page in claude.ai, so these rows suit a reminder.

`descriptive` means not rated, even when attested. It covers information-only controls, which have no recommended value, and also controls that do not apply or could not be read. Attesting will not give such a row a rating, so the alert should list these separately.